A workspace spend limit acts as the last line of defense against overspending across an entire Claude Platform workspace. It caps damage and does nothing to lower what each task costs. One exception affects its coverage: on the Default Workspace, the limit can miss some usage, with Managed Agents sessions as an example. Usage that slips past it there is covered by the organization's spend limit.